**Limiting what pull request reviews cost each month**

A Team or Enterprise organization may want a ceiling on what Claude's automated GitHub pull request reviews cost in a month, since they are billed by token usage. A monthly limit can be configured by opening https://claude.ai/admin-settings/usage, the page labeled Organization settings > Usage. The limit to set there is the one for the Claude Code Review service, which covers Code Review for Claude Code.